The Claude Tag Get Bundle endpoint, part of the Claude API's beta organization API, returns one Bundle without the access that the Bundle grants. A Bundle is a named set of access for Claude in a Slack channel or workspace. Four separate endpoints supply those details: Get Bundle Plugins returns its Plugins, Get Bundle Repositories returns its repositories, List Bundle Credentials returns its credentials without any secret, and List Bundle Domains returns its domains.